One Claude API call in the Anthropic Python SDK can give you both the response headers and the normal `Message` object. Make the request with `client.messages.with_raw_response.create(...)` and read whatever headers you need from the result. To get the `Message` that a plain `messages.create()` call would have produced, call `parse()` on that same result.

```python
raw = client.messages.with_raw_response.create(
    model="claude-opus-5-6",
    max_tokens=1024,
    messages=[{"role": "user", "content": "Hello"}],
)
print(raw.headers.get("request-id"))
message = raw.parse()  # same Message as messages.create()
```